Depth of consensus data varies by company and coverage, so the S&P Global tear-sheet skill has Claude report only what its tools return and forbids fabricating or estimating any consensus number. A thinly covered company might end up with just revenue and EPS estimates, which the skill still considers valuable. Where nothing exists, the Consensus Estimates part is dropped and replaced by "Consensus estimates not available." Mean Price Target, # of Estimates and Buy / Hold / Sell appear only when that data is returned, never as empty rows, in the Equity Research Tear Sheet's analyst consensus block.